Because the coding agent in Anthropic's archived re:Invent 2025 demo writes the whole CDK stack to `infrastructure/lib/{project}-stack.ts`, a build plan has to describe the AWS resources in enough detail for a full implementation. That means an HTTP or REST API in API Gateway, each Lambda handler and its route, DynamoDB tables and GSIs (global secondary indexes) or RDS instances, IAM roles and policies, and S3 buckets when more than the preview bucket is needed. These details go in the `cdk_stack` element of `BUILD_PLAN_TEMPLATE.md` in riv2025-long-horizon-coding-agent-demo.